**Passing a Slack request to another team without losing its context**

Sometimes a request in an intake channel belongs to a different team, such as a refunds question meant for #payments-eng. Claude Tag can open a fresh thread in that team's channel, carry the request over as background, and link it from the first thread so the requester follows along and isn't re-asked for details. This works only when the destination is a public channel that includes you and Claude. The command is `!fork`, typed within the original thread in the form `@Claude !fork #payments-eng take this request: ...`.